**Refused inclusions in srt's Windows profile grant**

An inclusion is a directory added to Anthropic Sandbox Runtime's profile read grant on Windows (alpha), for example with `srt-win profile grant --include <path>`. srt refuses an inclusion that is an excluded path or lies inside one. It also refuses the temporary directory and anything in it. An inclusion that lies above an excluded path is admitted, and it is granted child by child instead of whole.